**Q: I kicked off a big dynamic workflow in Claude Code and then had to quit. It keeps chugging along without me, right?**

It doesn't. A dynamic workflow is a JavaScript script, written by Claude, that orchestrates many subagents at once. If you background your session or exit Claude Code while a run is in progress, the run won't continue on its own. The only thing that gets it moving again is Claude relaunching it with a `Workflow` call. That relaunch replays the run from its saved results, so agents that finished usually return what they already produced. In practice, when you come back, check whether the run has continued, and ask Claude to relaunch the workflow if it hasn't.